**Honest question: is swapping `global.` for `eu.` in a Claude model ID on Bedrock just a naming thing? Same model either way, right?**

The model is the same, but the prefix changes how the request is handled. On Amazon Bedrock, the prefix of a Claude inference profile ID (`global`, `us`, `eu`, `jp` or `au`) determines where AWS sends the request through cross-region inference, which AWS abbreviates as CRIS. It has an effect on pricing as well. So `global.anthropic.claude-opus-5-5` and `eu.anthropic.claude-opus-5-5` both call Claude Opus 5.5, with different routing.

Before you swap, confirm that the model takes the new prefix, because support varies. Claude Opus 5.5 is listed with all five prefixes, while Claude Opus 5.6 is listed with `global` and `us` only.